# Worked example: fixing editor warnings with Claude Code in WebStorm

A developer runs `claude` in an external terminal and expects the WebStorm integration to connect by itself. The thing to check in that case is whether `claude` was launched from the IDE's integrated terminal, and it wasn't. She runs `/ide`, which reports "No available IDEs detected". She confirms that the Claude Code plugin is installed, finds it disabled, enables it, restarts WebStorm completely, and starts `claude` from the integrated terminal.

The CLI now connects automatically to the plugin's local MCP server, named `ide`, which supplies the native diff viewer, the selection for `@`-mentions, and inspection diagnostics. She won't find it in `/mcp`, where it is hidden because it needs no configuration. It matters only if her organization allowlists MCP tools with a `PreToolUse` hook.

She highlights a function in `src/auth.ts` and asks Claude to fix its warnings. Each prompt includes her selection and the active file's path, marked in the transcript by a `⧉ Selected N lines from <file>` line. To exclude a sensitive file such as `.env`, she could add a `Read` deny rule, which applies to the selection and open-file notice on a best-effort basis.

To read the editor's errors and warnings, Claude can call `mcp__ide__getDiagnostics`. One call covers one file: the file Claude specifies or, if it specifies none, the file in her active editor.

While Claude works, she selects a second function, types a follow-up and presses `Enter` to queue it. She then selects other code. The queued message keeps the second function, because that was her selection at the moment she pressed `Enter`.